Logs at the proxy of a parking-app company show an API key arriving on requests that were meant to carry none, since the proxy supplies its own. The Go code still deletes `X-Api-Key`, as it always has.

Anthropic SDKs for Claude API version `2026-10-21` send the key as `Authorization: Bearer <key>`, so deleting the old header removes nothing. The header to remove is `Authorization`:

```go
client.Messages.New(ctx, params, option.WithHeaderDel("Authorization"))
```

Other SDKs have equivalents:

- Python: `extra_headers={"Authorization": omit}`
- PHP: `Authorization` set to `null` in `extraHeaders`, or removed in a middleware when this applies to the whole client
- Ruby: `"authorization"` set to `nil` in `extra_headers:`

An authentication token travels in the same header, so this removal drops a token as well. It suits requests that should leave the client without a credential, not requests meant to send only a token.